**Planning note: building the server inventory for the Claude Desktop encryption change**

*Scope.* In Claude for Government and Claude Desktop on third-party (3P), Claude runs tools like `git`, `curl`, and `ssh` in chats and tasks. Under an announced security change, those commands will no longer connect from chats and tasks to an HTTPS or SSH server whose only options are older encryption methods, such as DSA keys or finite field Diffie-Hellman key exchange.

*Deadline.* Plan around January 4, 2027. That date overrides any other shown in the app's notice about older servers or in the changelog. Track hosts for SSH remote sessions separately, because they fall under a separate notice with its own requirements and dates.

*What goes in the inventory.* Two groups of servers need checking:

1. Servers that the command-line tools in your plugins connect to.
2. Servers on your list of allowed hosts.

*Where the allowed hosts are listed.* For Claude for Government, the path in the admin portal is **Settings > Config > Sessions and access > Allowed network hosts**, and the entries can vary by organization and by directory group. For 3P, the list is the `allowedEgressHosts` setting in your configuration, which was previously called `coworkEgressAllowedHosts`. The Enterprise Admin Console shows it under **Organization settings > Desktop 3P > Capabilities > Allowed egress hosts**.

*Wildcards.* An entry such as `*` or `*.example.com` names no single server. For these entries, check the servers that your users actually have Claude connect to.

*Where to test from.* Run every check from your users' network.